**Pinned tool lists in the MCP connector (beta)**

A pinned tool list is a fixed copy of the tools that a Model Context Protocol (MCP) server returned. With the `mcp-client-2026-09-15` or `mcp-client-2026-11-21` beta header, the Messages API records the tool list each server returns, and the developer can pin it. Pinning matters because a server can change its tools at any time; with a pinned list, such a change doesn't alter what Claude receives partway through a conversation.